Three separate background queues clutter the code of an antiques auction site: one for requests with item photos, one where Claude looks up makers with web search, and one for multi-turn appraisal conversations. The developer kept them apart on the assumption that bulk processing only accepts plain, uniform text prompts.

The Message Batches API accepts almost any Messages API request for asynchronous processing. That covers vision, system messages, multi-turn conversations, extended thinking, and tool use with all server tools: web search, web fetch, code execution, MCP connectors, advisor, and tool search. It also covers Resumable Messages, which are in beta and continue a long response in a later request, plus most beta features. Each request is processed independently, so the three queues can merge into one batch. A few parameters, such as `stream: true`, are unsupported and return a validation error.